Before a user clicks "Analyze" in a patent search tool, the interface should warn when the selected filings are too long for one request. Afterward, the team wants the true size recorded. Today the developer guesses both numbers from page counts.

The Claude API offers one measurement for each moment. Ahead of sending, the token counting API estimates the request, which is what the warning needs. After sending, the `usage` field, present in every response, reports what the request actually consumed, which is what the log needs.

When comparing either figure with the model's context window, the developer should remember that Claude's output for the turn also counts. If the tool uses prompt caching, the input in `usage` is divided among `input_tokens`, `cache_read_input_tokens` and `cache_creation_input_tokens`, and the log should add all three.